Polling for work, claiming a session, and returning tool results are handled by a prebuilt worker in many Claude Managed Agents setups, since the `ant` CLI and the Python, TypeScript, and Go SDKs ship one. One platform departs from that pattern. If your self-hosted sandbox (beta) serves sessions from Claude Models on Google Cloud (Anthropic managed), you write the worker yourself, and the API surface it talks to is the Environments Work endpoints.